**Design note: where linking failures surface in Claude Platform OAuth linked billing (beta)**

*Scope.* This note covers the linking stage, where `auth.claude.com` returns errors. Billing errors come from the Claude API and are handled separately. After a linking error no connection exists from that attempt, a connection being the record tying a customer's Claude organization to one of our user profiles.

*Decision 1: handle errors at two points.* Linking errors arrive on our redirect URI or from the code exchange. `user_profile_already_linked` can use either route. If the person returns to the app, the redirect carries `error=user_profile_already_linked` and our `state`. If the conflicting connection was made after the approval, the token endpoint returns it. A successful pushed authorization request tells us nothing about this conflict, since that request succeeds anyway.

*Decision 2: expect one situation under two codes.* When we send a profile linked to an organization the person can't approve for, we might get `user_profile_already_linked`, or `access_denied` because the approval page offered no organization and the person clicked back to the app. That empty page also occurs when the person lacks the Admin or Billing role everywhere, when the app is live and their only organization owns it, or when their organizations are all of a kind that can't link.

*Decision 3: never unlink automatically.* For the description starting `This user profile already has an active connection`, the person may simply be signed in to an account that can't approve for the linked organization. Unlinking stops billing that profile's customer, so support asks first. A customer who stays keeps the connection, and an Admin or Billing role holder in the linked organization approves with the same profile if needed. A customer who moves goes through the procedure for moving to another organization.